For committing changes, pushing them and opening a pull request (PR), the anthropics/claude-code repository on GitHub carries a dedicated Claude Code command. Its frontmatter, the settings block at the top of the file, summarizes that job in one line: "Commit, push, and open a PR". The command is stored as a Markdown file inside the repository's `.claude/commands` folder, at this path:

```
.claude/commands/commit-push-pr.md
```